"Claude for Life Sciences: Accelerating Discovery from Hypothesis to Breakthrough" is an Anthropic webinar addressed to two audiences: people evaluating AI for their research teams and people scaling deployments that already exist. According to Anthropic, viewers in either group will leave with practical insights on achieving measurable outcomes in four areas, namely drug discovery, experimental design, literature analysis and research efficiency.